**Why Workato chose Claude**

Workato selected Claude as the foundation for its workflows because of performance and trust, according to Anthropic's case study, which does not tie this assessment to a specific model version. Chief Technology Officer Adam Seligman said Workato had found Claude "exceptional at maintaining context across complex workflows." He called it "one of the few models we trust to handle sensitive, enterprise-grade actions safely," especially with financial approval and when working with Workato Enterprise MCP servers, Workato's managed connections to business systems.